# Four assumptions about stopping that async tools overturn

Developers often expect a limit to freeze a session in place. In Claude Managed Agents (beta) with async tools, where an agent's scripts can have calls open, the rules are more specific.

**"The budget cap ends spending instantly."** A session budget, whose amount is in cents ("500" is $5), blocks new calls at its cap. Scripts and calls that are already open can continue, adding to the list cost until they end. Allowing a call at the cap still runs it.

**"Anything already running survives the cap."** MCP Tasks, the long-running MCP calls, are the exception. When they are the only calls running on a thread, the server cancels them and ends their scripts. Those scripts' open calls are closed, even ones waiting on you.

**"A script can retry its way past the cap."** The first new call returns an error. A further call leads the server to end the script as soon as its open calls have results. Scripts that the server paused because the agent has a lot of unread output are at risk too: they end once no call on that thread runs or waits on you. Keeping them requires raising or removing the budget before any of the thread's open calls gets a result, which for a waiting call means before you answer.

**"A workflow run's calls stay answerable."** A run's thread follows the subagent rules, with two additions. Any stop other than the budget fails the thread, ends its scripts and closes its open calls, waiting ones included. Success cleans up as well: once the server accepts the thread's result, scripts end and their calls close. After the thread is archived, a result sent for one of those calls can return 400.